**Self-test: four scenarios with Claude's advisor tool**

All scenarios use the beta advisor tool in the Messages API (type `advisor_20260301`), through which an executor model gets mid-generation guidance from a stronger advisor model.

**1. A response ends with a `server_tool_use` block for `advisor` and no result. What is the stop reason?**
That depends on your own tools. If no client `tool_use` block in the turn is waiting for you, it is `"pause_turn"`, and the advisor runs when you resume. If the executor also called one of your tools, it is `"tool_use"`. You send the `tool_result` blocks, and the pending advisor call runs at the start of that next request.

**2. A literature-review agent has no advisor instructions in its system prompt. Is something missing?**
Probably not. The built-in description already steers the executor to consult early in complex tasks and on hitting difficulty, which typically suffices for research.

**3. The advisor states that a method requires sorted input. The paper in the transcript says otherwise. May the executor deviate?**
Yes, under the advice-handling block that Anthropic suggests for coding prompts. Advice gets serious weight, with two grounds for adapting: primary-source evidence against a specific claim, or a step that was followed and failed empirically. A passing self-test is neither. It indicates the test misses what the advice is checking.

**4. An overnight job uses batch processing plus context editing. What needs attention?**
Batches are supported, with `usage.iterations` given per item. Context editing needs care: `clear_tool_uses` is not fully compatible with advisor tool blocks, and `clear_thinking` with `keep` set to anything other than `"all"` causes misses in the advisor's own prompt cache. That raises cost and leaves advice quality untouched.